**`startPing()` and `stopPing()` in the Zoom plugin's `ZoomWebSocketClient`**

`startPing()` is the keep-alive method of `ZoomWebSocketClient`, the example class in the Zoom plugin's WebSocket connection reference (anthropics/knowledge-work-plugins). It sets an interval of 30000 ms and sends `ws.ping()` on each tick, provided that the socket's `readyState` is `WebSocket.OPEN`. Its counterpart, `stopPing()`, clears that interval and runs when the connection closes or when `disconnect()` is called.

```javascript
startPing() {
  this.pingInterval = setInterval(() => {
    if (this.ws?.readyState === WebSocket.OPEN) {
      this.ws.ping();
    }
  }, 30000);
}

stopPing() {
  if (this.pingInterval) {
    clearInterval(this.pingInterval);
  }
}
```